Credentials are fresh and the IAM role includes `aiplatform.endpoints.predict`, yet a sports-recap generator gets a 403 on its very first call to `claude-opus-5-6`. The developer keeps regenerating access tokens without reading the error text.

The message is the clue. On Claude Models on Google Cloud (Google managed), the offering Google operates within Agent Platform, requests to Claude Opus 5.6 return a 403 error until the project turns on data sharing, and the message contains this phrase:

```text
requires data sharing
```

New tokens won't clear that error. Data sharing is a setting that gives Anthropic access to your prompts to Claude Opus 5.6 and its responses, and turning it on satisfies the model's 30-day retention requirement. One exemption exists: a project approved to use the model with zero data retention doesn't need data sharing turned on.